Budget analysts at a city finance office complain that longer jobs they hand to Claude crawl along or stop partway. Their administrator, Dolores, notices that the affected machines are older Windows laptops with 4 GB of memory.

Those jobs are tasks in Cowork, the agentic workspace in Claude Desktop, and the laptops fall below the planning figure. For Claude Desktop connected to Claude for Government, each Windows device should have at least 8 GB of memory. With less, Cowork tasks can run slowly or fail. Disk space matters as well: plan for about 20 GB free on the drive that holds `%LOCALAPPDATA%`, because that is where Cowork keeps its workspace. Dolores should measure free space on that particular drive, and upgrade or reassign the laptops that have under 8 GB of memory.